Social Ads by OG, a Claude marketplace plugin that creates and manages ads on live TikTok, LinkedIn, Meta, Snapchat, Pinterest and Reddit accounts, describes how new work begins. According to its listing, new campaigns start paused, except on LinkedIn, where they start as drafts. The listing also says that account changes show a preview first.